Months after a sports-statistics agent went live, a colleague added a cluster-wide rule so that any pod could look up service names. The agent's sandboxes kept starting normally, so nobody gave the change a second look.

A successful start doesn't settle the question. In self-hosted Claude Managed Agents on Kubernetes, a network policy that grants cluster DNS to all pods also lets sandboxes send data out in their lookups. When `egress.mode` is `closed` or `gateway`, exclude pods with the label `anthropic.com/role: sandbox` from any policy like that.

Each sandbox runs startup checks, refusing to start if it can connect to an address that should be blocked, but those checks can miss this DNS access. For that reason, run the DNS checks from the documentation in your release's archive once at install time and again whenever your policies change, as they did here.